Gardeners type requests like "Plan a shady border" into a nursery's website, and a Go handler must pass that text to an agent. The developer's first attempt put the text block directly in the list of events, which does not compile.

In the Go SDK, a Claude Managed Agents user message has two layers of union types, which are structs where one `Of...` field picks the variant. The outer layer fills the `Events` slice: a `BetaManagedAgentsEventParamsUnion` with `OfUserMessage` set. The inner layer fills that message's `Content` slice: a `BetaManagedAgentsUserMessageEventParamsContentUnion` with `OfText` set.

```go
params := anthropic.BetaSessionEventSendParams{
    Events: []anthropic.BetaManagedAgentsEventParamsUnion{{
        OfUserMessage: &anthropic.BetaManagedAgentsUserMessageEventParams{
            Content: []anthropic.BetaManagedAgentsUserMessageEventParamsContentUnion{{
                OfText: &anthropic.BetaManagedAgentsTextBlockParam{
                    Text: "Plan a shady border",
                },
            }},
        },
    }},
}
_, err := client.Beta.Sessions.Events.Send(ctx, session.ID, params)
```

Both `Of` fields take pointers. The handler should open the event stream before this send, since the stream delivers only later events.